The `id` found under every group type in `items.group` of the `anthropic_workspace_rate_limits` data source (Anthropic Terraform provider) is a read-only, opaque identifier of the rate-limit group. An example is `rlg_01VPTCmyiu5ZLsWkcxYG2pY8`. This value is the same in every organization and never changes. The rate-limit entry's own identifier behaves differently, as it differs per organization.